Long documents can fill an asynchronous Claude submission before the request count becomes a concern. Consider 10,000 prompts of about 50 KB each: together they come to roughly 500 MB, close to twice the 256 MB allowed, even though 10,000 is only a tenth of the 100,000-request ceiling. Such a job needs at least two submissions. Both figures, 100,000 requests and 256 MB, are the per-batch limits of the Message Batches API, which processes Messages API requests asynchronously.